**Q: Claude Desktop on Amazon Bedrock, no web search. Fix?**

Amazon Bedrock doesn't offer Web Search natively for Claude Desktop on third-party (3P). Web Search is normally a server-side tool that the inference provider runs, so on Bedrock there is nothing on the provider side to handle the query.

Use the built-in web search. It is a bundled server called `websearch` that you add as an entry in the `managedMcpServers` configuration key. Because the search runs inside the desktop app itself, it works with every inference provider, Bedrock included. You choose the backend: Brave, Tavily, Exa, or a search server that you run.